**Why does the Anthropic SDK have both `client.files` and `client.beta.files`?**

*I'm new to the Claude Files API, and autocomplete in Python offers me two entry points. Which one do I pick?*

Pick `client.files` for everyday work. Anthropic's SDKs expose the Files API, which stores uploads for reuse by `file_id`, in two namespaces: a stable one for normal use and a beta one for Files features that are in beta. The spelling depends on the language:

| SDK | Stable | Beta |
| --- | --- | --- |
| Python, TypeScript, Ruby | `client.files` | `client.beta.files` |
| C#, Go | `client.Files` | `client.Beta.Files` |
| Java, Rust | `client.files()` | `client.beta().files()` |
| PHP | `$client->files` | `$client->beta->files` |

The Files API itself is out of beta, so the stable namespace needs no beta header.